`np.dot` is what the Claude Cookbooks Voyage AI example uses to score documents against a query. This works as cosine similarity because Voyage embeddings are normalized to length 1, which makes dot product and cosine similarity the same. Below, `doc_embds` holds the document embeddings and `query_embd` the query embedding, and `np.argmax` selects the best match:

```python
import numpy as np

similarities = np.dot(doc_embds, query_embd)

retrieved_id = np.argmax(similarities)
print(documents[retrieved_id])
```